Mei runs staff security education at a manufacturing firm. Her exercises feel generic, and she would like them to reflect threats that attackers really use. The firm's AI agents and everyday processes are targets too, and her program ignores them.

Human Risk Management, one of the defenses in Doppel, addresses this. Doppel is a social engineering defense platform powered by Claude. Its Claude Marketplace listing says Human Risk Management hardens three kinds of targets: the people, the AI agents, and the workflows that attackers go after. It does so by turning threats into three things. The first is red-team simulations, which are practice attacks staged by defenders to test readiness. The second is training, and the third is risk modeling. On the listing's description, Mei's exercises would be drawn from threats, and agents and workflows would be covered alongside employees.